Pacific Community Ventures (PCV) was at an early stage with its Claude underwriting co-pilot, a tool to support loan decisions, at the time of its Claude case study. The lender had set aside two months for testing and was targeting a rollout for late September if all went well. The co-pilot augments underwriters' decisions in a way that, as Chief Data Officer Sachi Shenoy put it, "never replaces the human."